**An extra scope in the authorization request**

Reviewing logs, Carlos sees `offline_access` in sign-in requests from Claude Desktop, though he never listed it when configuring his agency's managed MCP server. Claude Desktop adds it so that the authorization server issues a refresh token, which lets the app renew access in the background instead of making users sign in again.

The addition happens only when two conditions hold: the authorization request carries a scope, and the authorization server's metadata lists `offline_access`. If either is missing, Claude Desktop doesn't add it on this basis.

An administrator who wants different scopes sets `oauth.scope` and `oauth.appendOfflineAccess` on the server's `managedMcpServers` entry. Carlos should plan such a change, because editing `oauth.scope` makes users sign in to the server again.